AWS IAM (SigV4) authentication is common to all three AWS offerings of Claude: Claude Platform on AWS, Amazon Bedrock `bedrock-mantle` and Amazon Bedrock `bedrock-runtime`. Each one also accepts an API key as an alternative, but the key type is not the same everywhere. The two Bedrock offerings take an Amazon Bedrock API key. Claude Platform on AWS takes a Claude Platform on AWS API key.